**Checklist: auditing where Claude Opus 4.7 runs in a multi-cloud deployment**

Use this checklist when a team needs to find every place that still calls Claude Opus 4.7, a legacy model that Anthropic released on April 16, 2026.

1. **Search for three identifier spellings.** The model ID depends on the platform. Amazon Bedrock uses `anthropic.claude-opus-4-7`, and Amazon Bedrock (bedrock-runtime) uses `global.anthropic.claude-opus-4-7`. The bare form `claude-opus-4-7` appears on five platforms: the Claude API, Microsoft Foundry, Claude Platform on AWS, and both variants of Claude Models on Google Cloud (Google managed and Anthropic managed). All three spellings contain the substring `claude-opus-4-7`, so one text search finds them.

2. **Do not treat the two AWS-related names as one.** Claude Platform on AWS takes the bare ID, while the Amazon Bedrock entries carry a prefix.

3. **Record the lifecycle status.** Write down "Active (legacy)". The model is still available, so nothing found in the audit is broken because of its status.

4. **Record the retirement commitment exactly.** Retirement will come no sooner than April 16, 2027. That date is the earliest possible one, not an announced shutdown day.

5. **Flag workloads that depend on recent knowledge.** Claude Opus 4.7 has a reliable knowledge cutoff of January 2026, meaning the date through which its knowledge is most extensive and reliable. Its training data cutoff is January 2026 as well.

6. **Name the successor in each ticket.** Claude Opus 5.6 is the current Opus model and the one that developers on Claude Opus 4.7 should consider migrating to.